Memory files written through Claude's memory tool are held in client-side storage, meaning infrastructure that belongs to the developer's application. Its zero data retention (ZDR) details read: "Client-side memory storage where you control data retention." The developer, and not Claude Platform, decides how long those files last, for example by periodically deleting ones that have gone unaccessed for a long time. Client-side storage does not lift the model condition, since ZDR restrictions still apply to Covered Models.